A customer whom you have found eligible can still be declined. Your part, on paths that require eligibility, is to run the check on your own systems and flag the customer's user profile (the API record for their Claude requests) as eligible. The approval or refusal that follows is Anthropic's. If Anthropic told you that your customers apply directly, leave out both of your steps. This division of work governs the eligibility mark in Enterprise Frontier Safeguards (EFS) for customer traffic, a beta feature.